Prompting best practices is the name of Anthropic's guide for adapting a prompt to Claude. It is relevant to anyone using the OpenAI SDK compatibility layer, the feature that lets code written with an official OpenAI SDK send requests to the Claude API, mainly to test and compare model capabilities. A prompt that has been adjusted extensively is likely to be well-tuned to OpenAI specifically. In that case, consider reworking the prompt for Claude with the help of this guide.